"Which port do you want me to open?" asks the network administrator at a furniture manufacturer. A developer is building a parts-lookup assistant with Claude, and the parts data sits behind a private Model Context Protocol (MCP) server in the factory's network. Both assume that Claude must call in from outside, which would mean writing a new inbound firewall rule.

With an MCP tunnel, that rule is unnecessary. An MCP tunnel is a path from Claude to a private MCP server, and its connections start inside the company's own network. Because the network side initiates them, the firewall doesn't need inbound rules.

The developer can tell the administrator to leave the inbound configuration alone. If the assistant is built with the Messages API or Claude Managed Agents, the next step is to request access to MCP tunnels on Claude Platform, where the feature is in research preview.